**How to request a workflow planning template from Claude in Claude.ai**

These steps produce a planning template that a nonprofit can fill out and return to Claude for a workflow solution.

**1. Upload files about the real process.** Attach documents such as a PDF of your monthly donor report process or your volunteer intake form. They give Claude real context, so the result is not just a generic template.

**2. Ask for an artifact.** An artifact here is a fill-in planning template that Claude creates. Name the topics and the format in your prompt:

```
I need help defining a workflow improvement opportunity at my nonprofit.
Create a detailed artifact that asks me questions about:
- What the current workflow looks like
- Where the pain points and bottlenecks are
- What inputs and outputs are involved
- What success would look like
- Any constraints we're working within

Use clear sections and fill-in-the-blank areas. When I complete it, it
should provide a file I can give back to Claude. Include clear
instructions at the end for using the completed template with Claude.
```

**3. Work through the template.** Capture the workflow challenge carefully. If you have an anonymized sample report, a template that staff use today, or example data, mention it in your answers.

**4. Return the completed template to Claude.** Upload the samples you mentioned alongside it, because Claude designs better solutions when it can see the real materials. Ask it to design a solution that fits your nonprofit's needs and constraints.

The overall sequence is to get the template, complete it, and bring it back.